**I've got five novel manuscripts, roughly 100,000 words each. Could Claude Fable 5.1 read them all in one request?**

By the rough conversion they fit, with little to spare. Claude Fable 5.1's context window is 1M tokens, the units in which a model counts text. On the current tokenizer, introduced with Claude Opus 4.7, 1M tokens is roughly 555k words or 2.5M Unicode characters. Your 500k words sit under the word estimate, but check the character count as well, since both figures are approximations.

Beware of older estimates. Models from before Claude Opus 4.7 fit about 750k words in 1M tokens, which would suggest far more headroom than you have here. For comparison, a 200k-token window is roughly 150k words, enough for just one of these manuscripts.